**How to install a first community skill with legal-builder-hub**

These steps follow the first task suggested by the cold-start-interview skill of the legal-builder-hub plugin, part of Anthropic's anthropics/claude-for-legal repository: browse the registry, pick one skill that matches a current project, install it and see how the allowlist gate feels.

1. **Know the default registry.** A registry is a source of community skills. The plugin watches one by default, lpm-skills (github.com/legalopsconsulting/lpm-skills), which covers legal project management and is practice-area agnostic.

2. **Browse.** Run the browser to see what other practitioners have built for your practice area. The same command lets you add registries other than lpm-skills.

   ```
   /legal-builder-hub:registry-browser
   ```

3. **Pick one skill.** Choose something that fits a project you are working on now. If you would rather not choose, tell Claude what is on your plate and have it pick.

4. **Install it.** The installer adds the community skill to your environment, and the skill is license-gated and allowlist-checked before it runs.

   ```
   /legal-builder-hub:skill-installer
   ```

5. **Connect a research tool if one of your installed plugins needs it.** Do this before the first installed skill that cites authority. Without a research tool, skills will flag every citation as unverified. The way to connect depends on where you work:
   - In Cowork, go to Settings → Connectors.
   - In Claude Code, authorize the tool when a skill prompts you.